**Q: Does the Claude data export record which artifacts I hearted, and what I put on my profile?**

Yes to both. Your Claude profile is part of the export, along with a list of the artifacts you added to your profile or Explore. That list also covers artifacts you asked to add.

Your hearts are included as well. Every heart entry shows when you gave it. The link to the hearted artifact appears only if that artifact is still public, so a heart on one that is no longer public comes with its timing but no link. These are records about artifacts, not copies of them: the export doesn't contain artifacts' text or files.